How total cost basis moved from opening to closing, how much gain was realized, and whether the roll-forward balances are the first questions the tres-report-analyzer skill in the TRES Finance plugin for Claude Code sets for one report. Its playbook then asks for the five assets with the largest realized gains, the five with the largest realized losses, any rows whose check columns are not zero, and the period's overall shift in unrealized gains. The report is TRES Finance's Cost Basis Roll Forward, coded `COST_BASIS_ROLL_FORWARD`.